Priya builds internal tools for a property management office. Her first attempt at chat buttons needed a new script for every overdue rent notice, with the tenant and amount typed into the code. Her second attempt used one vague script for everything, and the buttons lost their detail.

Actions in the Claude Agent SDK email-agent demo take a middle route called the hybrid template + instantiation model. An Action is an operation that the user runs with one click in the chat. The template half defines a user-specific pattern together with a handler function, the code that performs the work. The instantiation half belongs to the chat agent, which fills the template with precise parameters during the conversation.

Priya would write one rent-reminder template for her office. When a manager asks about a late tenant, the agent supplies that tenant's details as the parameters.